**When identity provider groups don't match real teams**

*Our IdP groups are a mess, organized by office location and app access. None of them equals "Finance" or "Marketing." Are we stuck with poorly scoped smart reports on Claude Enterprise?*

No, groups aren't the only filter. When identity provider (IdP) groups don't map cleanly to functional teams, you can scope a smart report by department or cost center instead. Pass department and cost center from your IdP via SCIM, then filter on those values when you set up the report. Your organization has to be in SCIM provisioning, with department or cost center fields in the user payload, for this to work. A finance report could then be scoped to the finance department.